**Import as my own** is the answer you select when Claude Desktop (Claude for Government) asks whether a zip file is your own export and you made the file yourself. The question comes at the end of the zip file import on the new computer. To get there, open **Settings > Import & export**, select **Import**, then **Choose file**, pick the zip file, select **Continue**, and select **Import**.